To test new builds of its exhibit-signage plugin without disturbing staff, an aquarium's developer maintains a duplicate "staging" plugin and copies files across by hand.

Pinning in the Plugins API (Claude Enterprise only) covers this with one plugin. She sets the version that staff should stay on:

```
POST /v1/organizations/plugins/{plugin_id}

{"served_version_id": "<the version's ID>"}
```

The request is sent even when that version is already served, and it sets the pin through the API however any earlier pin was set. From then on, her uploads are stored without being served, so each can be checked first. The step is permanent: a plugin cannot be unpinned, and every later build must be promoted with the same request. The pin always holds back her own uploads, but not always a version that an administrator saves in claude.ai.